**Besides `citations`, what optional fields can go on a Claude search result block? I'm writing a type definition.**

There is one other: `cache_control`. It's an optional object that holds cache control settings, for example `{"type": "ephemeral"}`. Your type for a Claude API `search_result` block (content of your own that Claude can cite) therefore has four required fields, `type`, `source`, `title` and `content`, and two optional objects, `citations` and `cache_control`. A block that uses both looks like this:

```json
{
  "type": "search_result",
  "source": "https://docs.company.com/product-guide",
  "title": "Product Configuration Guide",
  "content": [{"type": "text", "text": "The default timeout is 30 seconds."}],
  "citations": {"enabled": true},
  "cache_control": {"type": "ephemeral"}
}
```